**Q: I'm new to SSH. Claude Desktop says "SSH host key verification failed" when I start a remote session. What does that mean, and what do I do?**

The host's key is how your device recognizes that host. Claude Desktop shows this error when the key has changed, or when it isn't in your device's `~/.ssh/known_hosts` file and wasn't trusted in the app.

The usual fix is to connect to the host from a terminal on the same device, check and record the current key, and then retry in Claude Desktop.

One exception: if Claude Desktop uses the device's OpenSSH client and `StrictHostKeyChecking yes` applies to the host, the terminal connection doesn't record the key. It must be checked and added to the system-wide `known_hosts` file, or the host needs a certificate from your host certificate authority.